Every Claude model can use web fetch, and the tool is eligible for zero data retention (ZDR), but three caveats apply. First, restrictions apply to Covered Models. Second, website publishers might keep request data such as fetched URLs and request metadata according to their own policies. Third, dynamic filtering (Claude running code to filter fetched content) makes `web_fetch_20260209` and later versions ineligible for Legacy ZDR or EFS ZDR by default. The setting that switches dynamic filtering off goes on the tool definition: `"allowed_callers": ["direct"]`.